Two IDs appear in the paused response that a hotel revenue dashboard receives from Claude: `srvtoolu_abc123` and `toolu_def456`. The developer has run the requested query and is unsure which one to attach to the rows.

With programmatic tool calling on the Claude API, Claude's code calls your tools from a code execution container (tool version `code_execution_20260120` or later). The `server_tool_use` block, `srvtoolu_abc123`, is the code run itself. The `tool_use` block, `toolu_def456`, is the call that code made to your tool, and it is the one you are answering. Put its `id` in `tool_use_id`, and supply the output as a string, such as JSON rows:

```json
{
  "type": "tool_result",
  "tool_use_id": "toolu_def456",
  "content": "[{\"customer_id\": \"C1\", \"revenue\": 45000}]"
}
```

The `srvtoolu_` value also shows up as `tool_id` inside the call's `caller` field, where it identifies which code run issued the call.